# Troubleshooting: a skill or plugin is refused, broken, or blocked in Claude Desktop on third-party (3P)

These entries apply when an administrator has turned on skill scanning, the check for malicious content in users' skills and, from Claude Desktop 20.10192.0, uploaded plugins.

**The app refuses the upload.** With scanning on, Claude Desktop rejects skills and uploaded plugins that fall outside its size and file type limits. Compare the files with those limits. A `.zip` file inside the upload and a `.git` folder are two things that are refused.

**The upload was accepted but misbehaves.** Scanning makes the app change some characters in the skills and plugins that it accepts, and those changes can break them.

**The page shows Blocked.** The saved version failed its scan and can't be used. The user can fix the skill or plugin and upload it again, and that upload starts a fresh scan.

**The administrator wants to allow a blocked item.** This is possible in Claude Desktop 20.24353.0 or later, provided the item's page has the **Copy fingerprint for your admin** button:

1. Read the item's files first.
2. Ask the user to click the button.
3. Add the fingerprint to `skillScanningAllowedFingerprints`.

When the block came from an earlier version of the app, the user must upload the item again before these steps.

**Scanning was turned off, and the item is still blocked.** That is expected, since switching scanning off unblocks nothing. While it stays off, though, the app doesn't scan, so re-uploading a **Blocked** or **Not reviewed** (no scan result) skill or plugin, or editing such a skill, makes it usable.